The streaming Messages API, called as `client.Messages.NewStreaming()` in the Anthropic Go SDK, is the option to consider for longer-running requests to Claude. A large `MaxTokens` value should be avoided on a request that doesn't stream. The reason lies in the network: some networks drop idle connections after a certain period of time, and a dropped connection can make the request fail or time out without any response from Anthropic.